**An `ExecutorService` passed to `completionExecutor`**

`completionExecutor`, a builder method in the latest Anthropic Java SDK, accepts your own executor for async Claude API work. If that executor is an `ExecutorService`, closing the client shuts it down. Don't share it with other clients or with the rest of your application. Creating it inside the builder call keeps it dedicated to one client:

```java
AnthropicClientAsync client = AnthropicOkHttpClientAsync.builder()
    .fromEnv()
    .completionExecutor(Executors.newCachedThreadPool())
    .build();
```